The DynamicWhere.ex .NET library is summarized in the description of `dynamicwhere`, the skill in the Claude marketplace plugin that documents it. By that description, the library offers JSON-driven dynamic filtering, sorting, paging, joins, grouping and aggregation. These operations work over `IQueryable` and EF Core, which is short for Entity Framework Core.